**Model surgery: extending a trained scVI reference**

scArches (single-cell architecture surgery) adapts a pre-trained single-cell model to new data without retraining from scratch. The scvi-tools skill in Anthropic's bio-research plugin, kept in the anthropics/knowledge-work-plugins repository, includes a scArches guide whose third workflow is called model surgery. Its purpose is to extend an existing scVI reference model with new data, which the guide calls the query. The work is divided into three steps: freeze reference layers, prepare combined data, and choose a surgery approach.

The first step loads the saved reference and records where its cells sit in latent space before anything changes. The AnnData object holding the reference cells is read from the loaded model itself.

```python
reference_model = scvi.model.SCVI.load("reference_model/")
adata_ref = reference_model.adata
adata_ref.obsm["X_scVI_before"] = reference_model.get_latent_representation()
```

Next, every cell receives a label saying which dataset it came from. The two objects are merged with scanpy (imported as `sc`), and the matrix `X` is copied into a layer named `counts`.

```python
adata_ref.obs["dataset"] = "reference"
adata_query.obs["dataset"] = "query"
adata_combined = sc.concat([adata_ref, adata_query])
adata_combined.layers["counts"] = adata_combined.X.copy()
```

The third step offers two options, and the guide marks Option A as recommended. It aligns the query to the reference, builds a new model from the reference, and trains that extended model with `max_epochs=200`.

```python
scvi.model.SCVI.prepare_query_anndata(adata_query, reference_model)
extended_model = scvi.model.SCVI.load_query_data(adata_query, reference_model)
extended_model.train(max_epochs=200)
```

Option A passes only `adata_query` and the reference model. The merged `adata_combined` object is the input to the alternative, which retrains a model on both datasets.